Programmatic tool calling on the Claude API, in which the model writes one script to make its tool calls from a code execution container, has costs that offset part of its latency gain. There is a fixed overhead for starting the container and for writing the script. In addition, each tool call the script makes still goes out to your code and comes back. What the feature removes is the sampling of the model between calls, not the calls themselves.